Someone who built up analyses in the old standalone Claude Science desktop app can bring that work along by visiting https://claude.ai/move-claude-science, the page for adding it to Claude. The move is needed because the separate app has shut down. Its replacement is Claude Science inside Claude, which a user turns on there.